Follow-up prompts in Claude can target one slide of a deck that Claude has already created. A dense pricing slide is a good example. The user can ask Claude to split the implementation fee and the annual subscription into separate line items, move the support details into a smaller note at the bottom, and keep the layout consistent with the rest of the deck.